**What `self-hosted-files-2026-12-09` tells your server**

`self-hosted-files-2026-12-09` marks a request as one that uses the Files API on a self-hosted Claude Managed Agents server, where that API is in preview. It is the single addition to an upload: clients otherwise upload files just as they do on the hosted service. The server checks for it on five kinds of request, namely uploading, listing, reading, downloading and using a file. Any of those requests that omits the beta receives a `400` error.